A list of remaining items, an offer to keep going, or a halt at a routine obstacle are three ways a turn can close with the job still open. Claude Fable 5.2 sometimes ends turns like this when a task is long and has many steps. If it happens often in your agent, check the effort level that controls thinking depth, since the behavior is more frequent at `low` and `medium`. The API default is `high`.